**`render()`, `Turn[]` and `RepResult.perf`**

`render()` accepts a small adapter directly, which lets the full viewer, `build-report.mjs`, display a run directory shaped differently from the standard layout of the claude-api skill's `/claude-api hillclimb` loop. An adapter typically runs to a few dozen lines and follows the report schema kept in `shared/evals/report/`. It has three jobs: assembling `Turn[]` from the raw content blocks, computing `RepResult.perf` from `usage`, and declaring the metrics.